Suppose a CI script calls Anthropic's `ant` CLI several times in a row and authenticates with workload identity federation. Using the federation environment variables, each new process needs its own fresh identity JWT if the JWT carries a `jti` claim, since by default such a token works only once. Keeping the access token from one command to the next suits this script better, and a federation profile does that.